Anthropic's upgrade checklist for a newer Claude model has five items, in order:

1. See whether the model has data retention requirements.
2. Work through its migration guide, because changing only the model ID can cause errors.
3. Audit your prompts against the new model.
4. Sweep effort, the parameter for thinking, tool calling and self-verification; the default level and the amount of thinking at each level can differ.
5. Compare score and cost per completed task with those of your current model.